**Worked example: a core facility adopts the 10x Genomics extension for Claude**

A core facility manager processes samples for several research groups and has numerous analyses to keep track of. This is one of the four roles that the 10x Genomics integration for Claude is meant for, along with computational biologists, bioinformaticians and research scientists. The facility belongs to an organization on the Claude Team plan.

**Availability.** On Team and Enterprise plans, the Organization Owner's part of the setup is to make the desktop extension available to the organization. The Owner opens Admin settings > Connectors, clicks the "Desktop" tab, and finds "Allowlist" toggled off, which means that the organization does not restrict the desktop extensions its users can access. Everyone in the organization can already reach the Desktop Extension directory, so no further admin step is needed.

**Installation.** The manager installs the 10x Genomics extension personally, from inside the Claude Desktop App, and authenticates with a 10x Cloud Analysis account.

**Daily work.** With natural language prompts, the manager uploads data and then configures and launches Cell Ranger pipelines, without turning to command-line tools or a web interface. One group needs a Cell Ranger count analysis, and another needs a Cell Ranger multi analysis with multiplexing. When many samples arrive together, the manager batch processes them. Later the manager asks Claude for the status of the analyses, downloads the results, and works through the QC metrics in the same conversational way.